**Troubleshooting local MCP server setups**

These entries cover Model Context Protocol (MCP) servers that run as local processes on a laptop or workstation.

**Servers appear on managed machines that nobody requested.**
*Cause:* this is normal behavior. People install MCP servers the way they install editor extensions.
*Response:* administrators should plan on the assumption that they will not be asked first.

**Hundreds of laptops each run a copy of a server that only wraps a SaaS API.**
*Cause:* a server with no need for local access was installed as a local process.
*Response:* move it to a centrally managed remote deployment. Patching, auditing and control then apply to a single instance.

**A server can read tokens meant for other tools.**
*Cause:* a locally launched server may inherit the environment of whatever launched it, including secrets exported in a shell profile.
*Response:* pass secrets through the per-server configuration in the MCP client, so that nothing comes from the shell.

**One leaked token exposes several servers' work.**
*Cause:* the same credential was reused across servers.
*Response:* issue each server a credential of its own with a narrow scope, such as a fine-grained access token limited to one repository, so that a leak is contained and revocable.

**A tool's definition changed and the user never saw a prompt.**
*Cause:* the client does not ask again when definitions change.
*Response:* use a client that re-prompts on a tool definition change. Users should also skim the tool descriptions of each server they run.